**Q: An Encounter with no subject and no period looks incomplete to me, so my FHIR validator rejects it. Surely those two fields are mandatory?**

They are optional. Anthropic's `fhir-developer-skill` (anthropics/healthcare repository) names requiring `subject` or `period` on Encounter as a common mistake, because both have cardinality 0..1. Cardinality is the range notation attached to a field, such as `0..1` or `1..*`, and the skill's rule depends on its first digit: "Only validate fields with cardinality starting with "1" as required." Fields marked `1..1` or `1..*` are required, while fields marked `0..1` or `0..*` are optional. For Encounter in FHIR R4, the skill lists only `status` and `class` as required.